Claude Duet has its own way to delete data. That method is separate from the steps for deleting Claude conversations on the web, in Claude for iOS or in Claude for Android. A user of Claude's consumer products who wants to remove Claude Duet data uses the deletion method specific to Claude Duet.